An executive director at an animal rescue has a grant report on her screen, drafted with the `/grant-reporting` skill in Claude for Nonprofits, the plugin she runs in Claude Cowork. It reads well, but veterinary costs ran over budget, and she wonders whether she can simply submit it.

Three steps come first. She compares the figures in the draft with the rescue's program and financial records to confirm that they match. Next she finds each placeholder, the bracketed marker Claude leaves where a figure or explanation is missing, and either adds the number or writes the explanation herself. Finally, because a budget line ran over, she talks to her program officer at the funder before submitting. That conversation is also needed when a result fell short of its goal.